Ingrid, a research engineer at a robotics lab, has drafted a checklist for linking Claude to the lab's internal servers: call an API, create a certificate authority, sign a certificate, upload it, save everything.

MCP Tunnels (private beta) ships a setup binary that does this in one subcommand. `setup init` creates a tunnel via the Tunnels API, generates a CA and a server certificate, registers the CA, and writes all outputs.

The binary runs inside the gateway container. On Docker Compose the pattern is:

```shell
docker compose run --rm setup <subcommand>
```

On Kubernetes it runs as a Helm hook and CronJob. `setup init` requires an API base URL and an API token with tunnel scope, and Ingrid revokes that token once provisioning completes. The other subcommand, `setup renew-cert`, handles later server certificate renewals.